Fatima hosts a remote MCP server for a travel-planning team and saves partly answered questions between requests. To know whose answers are whose, she has been keying the records on a username that people type into a form.

Her questions use elicitation, the Model Context Protocol (MCP) feature that lets a server request information from a user through the client. The 2026-07-28 specification sets a rule for remote MCP servers that store elicitation state: user identification MUST be derived, when possible, from credentials acquired via MCP authorization. MCP authorization is the OAuth flow between the MCP client and the MCP server, and the `sub` claim is an example of an identifier that comes from it.

Fatima should therefore key her stored records on an identity taken from those credentials, such as `sub`. The storage itself MUST also be protected against unauthorized access.